**Must I hand-write a policy for every endpoint my team calls on Claude Platform on AWS, or are there ready-made ones?**

Ready-made ones exist. Claude Platform on AWS grants or denies API calls through AWS IAM policies, and managed policies cover the common access patterns. They include `AnthropicReadOnlyAccess`, `AnthropicInferenceAccess`, `AnthropicLimitedAccess` and `AnthropicSelfHostedEnvironmentAccess`.

If none of them matches what a role needs, write your own policy. Each API route maps to an IAM action under the `aws-external-anthropic` service prefix, so you can allow or deny at the level of those actions. For instance, `POST /v1/messages` is authorized by `aws-external-anthropic:CreateInference`, and `POST /v1/files` by `aws-external-anthropic:CreateFile`.